Two timed minutes of unplanned, untidied speech to Claude form the core of one Claude Academy exercise for life scientists. The topic is a recent problem from work, limited to what the learner's rules on sharing data with an AI permit. Worries, past attempts and the reasons the problem matters are all suitable material, along with anything else that comes to mind. The exercise is "Try speaking out loud," part of AI Fluency for Scientists (beta).